`voice-profile.md` in Anthropic's Small Business plugin ranks the material for building a voice profile, a record of how the owner writes, in order of quality:

1. The owner's sent mail to customers and prospects, 15 to 30 messages. The file says "Nothing else comes close."
2. Logged CRM emails and notes.
3. The owner's website, newsletter or social posts.
4. Three examples that the owner pastes in and says they were happy with.